**Our roadmap adds Managed Agents next quarter, and we're staying on Google Cloud. Does "Anthropic managed" versus "Google managed" matter for telemetry?**

*Right now we only call the Messages API and collect OpenTelemetry spans from the Anthropic SDK.*

It doesn't matter for today's workload, but it does for the planned one. Both Google Cloud offerings list Anthropic SDK OpenTelemetry tracing for the Messages API, with all models.

| Offering | Messages API | Managed Agents |
| --- | --- | --- |
| Claude Models on Google Cloud (Anthropic managed) | Available | Available |
| Claude Models on Google Cloud (Google managed) | Available | Not listed |

The Anthropic managed offering is therefore the Google Cloud option that lists SDK tracing for Managed Agents, and it does so for all models. The Google managed offering lists the Messages API alone.